**Forum thread: "I built a note-keeping agent in the Bedrock console. What can it do on its own?"**

**Question.** I'm trying the Claude Managed Agents beta on Amazon Bedrock. I created an agent in the Amazon Bedrock console, and I want it to keep notes about our projects. I can't find a memory directory in the sandbox, and I don't know what it may do without asking me.

**Accepted answer.** You won't find the directory, because memory stores aren't mounted on Amazon Bedrock. The agent reaches memory through a toolset: include `memory_toolset_20261030` in its tools.

What it may do depends on each toolset's permission policy. When `default_config` has none, these defaults apply:

- Memory toolset: `always_allow`. The agent writes and deletes memories without your approval.
- Agent toolset and MCP toolsets: `auto`, meaning that a call may run, wait for you, or be denied.
- Those same toolsets where `auto` isn't available: `always_ask`, meaning that each call waits.

Don't assume that this list describes your agent, though. The console sets its own values, so read the agent back and check. With the Python SDK, agents are under `client.beta.agents`:

```python
from anthropic import AnthropicBedrock

client = AnthropicBedrock()
```

Look at `default_config.permission_policy` on each toolset. The same field appears in the response whenever you create or update an agent, so you can verify it at those moments too.

**Follow-up.** Can I also use dreams with the store?

**Reply.** No. Dreams aren't available on Amazon Bedrock. Fast mode, session outcomes and webhook notifications aren't either.